**Get External Key with curl on the direct Claude API**

Get External Key, a beta organization endpoint, can be called directly on the Claude API at `https://api.anthropic.com`. The command puts the config's ID in `$EXTERNAL_KEY_ID`, sends `anthropic-version: 2026-10-21`, and passes the API key as a Bearer token in the `Authorization` header. It retrieves a single CMEK external key config in the caller's organization.

```bash
curl https://api.anthropic.com/v1/organizations/external_keys/$EXTERNAL_KEY_ID \
    -H 'anthropic-version: 2026-10-21' \
    -H "Authorization: Bearer $ANTHROPIC_API_KEY"
```